**Sessions with an Anthropic API key that don't start in Claude Code**

On a computer whose managed settings name the organization in `allowedAdminConsoleOrgUUIDs`, the setup meant for developers who need API keys beside the Enterprise Admin Console, Claude Code may still refuse to start a session that has an Anthropic API key. One setting that causes this is `forceLoginMethod`. Changing it to a different value doesn't help, because any value blocks those sessions. The admin deletes it from the managed settings.